An idea for speeding up a Claude API application can be reasonable and still leave the wait largely unchanged, because the time goes somewhere the idea has no effect. Suppose a developer proposes a shorter prompt, while most of the task's seconds are spent elsewhere. The right handling is to test the shorter prompt as requested and then demonstrate where the time actually goes. That demonstration takes the form of a measured number, which lets the developer see the limit of the idea for themselves.